**When programmatic tool calling fits**

Programmatic tool calling, the Claude API feature where Claude writes a script that calls your tools inside a code execution container, suits lookups that don't depend on each other. Fetching one timesheet for each engineer on a roster is such a case, since no lookup needs Claude's judgment about the previous one. The feature helps little when Claude has to reason over each result before it makes the next tool call, because results go to the script and Claude sees only what the script prints. Claude Haiku 4.5 doesn't support the feature.